**Response format of the cookbook's hosted agent server? And how do I know the stream is over?**

The HTTP server in the Claude Cookbook "Hosting your agent" notebook (May 22, 2026), which wraps a Python Claude Agent SDK research agent, sends each SDK message as two lines: `event: message`, then a `data:` line holding that message's JSON. When the run is finished, it sends `event: done` with an empty `data:` line. In outline, with the JSON shortened:

```
event: message
data: {"content": [...], "type": "AssistantMessage"}

event: message
data: {"subtype": "success", ..., "type": "ResultMessage"}

event: done
data:
```

Treat `event: done` as the end marker, and don't try to parse its `data:` line as JSON, since it is blank. With curl, add `-N` to turn off buffering so events show up as they arrive.